**Case study: a reporting deployment and its helpers**

An analytics group runs a Claude Managed Agents reporter through an `anthropic_beta_deployment`, all defined with the Anthropic Terraform provider. Every change to an agent publishes a new version, so the group chose deliberately which references move.

The deployment should always run the current reporter. An early draft omitted `version`, and the deployment stayed on its old version after the reporter changed. The fix references the attribute, so any apply that changes the reporter carries the deployment along:

```hcl
agent = { agent = { id = anthropic_beta_agent.reporter.id, version = anthropic_beta_agent.reporter.version } }
```

Inside the reporter's `multiagent_20261001` settings, this list names its delegates:

```hcl
subagents = { enabled = { predefined_agents = [
  { agent = { id = anthropic_beta_agent.researcher.id, version = anthropic_beta_agent.researcher.version } },
  { agent = { id = anthropic_beta_agent.checker.id, version = 2 } },
  { self = {} },
] } }
```

The researcher entry is updated by whichever apply changes the researcher. The checker remains on version 2, since a literal pins it. The third entry permits delegation to copies of the reporter. The group rejected `id`-only entries: those ignore new versions of their agent, then take the latest one whenever their position in the list changes, in addition to the first apply. The same entry rules hold for `workflows.enabled.predefined_agents`.

Months later a colleague archived the deployment's vault. The next run failed with no prospect of a successful retry, and the API paused the deployment. `status`, which is read-only, showed `paused`, and `paused_reason` held the explanation. Terraform does not resume paused deployments, so the group repaired the cause and unpaused it.